A developer at a logistics firm is building a Claude Code plugin that talks to the company's shipment service, and the service rejects every call because it doesn't know who is asking. The plugin connects through an HTTP MCP (Model Context Protocol) server, which carries its credentials in a `headers` object.

The MCP server types reference in the plugin-dev toolkit's mcp-integration skill (anthropics/claude-plugins-official) shows three patterns. Token-based:

```json
{
  "headers": {
    "Authorization": "Bearer ${API_TOKEN}"
  }
}
```

API key:

```json
{
  "headers": {
    "X-API-Key": "${API_KEY}"
  }
}
```

Custom auth, which pairs a token with a user ID:

```json
{
  "headers": {
    "X-Auth-Token": "${AUTH_TOKEN}",
    "X-User-ID": "${USER_ID}"
  }
}
```

She picks the pattern that the shipment service expects. All three read their values from environment variables, in line with the same reference's advice to store tokens there.